To find out whether a museum audio-guide script writer gets prioritized handling from the Claude API, its developer has been timing responses and guessing. The Python SDK can both ask for the handling and report what happened.

The request takes a `service_tier` argument, and the assigned tier comes back in `message.usage.service_tier`:

```python
client = anthropic.Anthropic()

message = client.messages.create(
    model="claude-opus-4-8",
    max_tokens=1024,
    messages=[{"role": "user", "content": "Introduce the Bronze Age gallery."}],
    service_tier="auto",
)
print(message.usage.service_tier)
```

With `"auto"`, this Claude Opus 4.8 request uses Priority Tier, whose requests are prioritized over all others, when capacity is available, and falls back to standard otherwise. A printed value of `priority` means Priority Tier was assigned. Service tiers are legacy, and Priority Tier requires an existing capacity commitment, which can no longer be purchased.